**What URL and credentials do I use to update a Claude environment on Google Cloud, the Anthropic managed option?**

On Google Cloud (Anthropic managed), the beta Update Environment request goes to `claude.googleapis.com`, with your project and workspace ID in the path ahead of `/invoke/v1/environments/$ENVIRONMENT_ID`. The bearer token is an access token printed by `gcloud`:

```bash
curl https://claude.googleapis.com/v1/projects/$ANTHROPIC_GOOGLE_CLOUD_PROJECT/locations/global/workspaces/$ANTHROPIC_GOOGLE_CLOUD_WORKSPACE_ID/invoke/v1/environments/$ENVIRONMENT_ID \
    -H 'Content-Type: application/json' \
    -H 'anthropic-version: 2026-10-21' \
    -H 'anthropic-beta: managed-agents-2026-04-01' \
    -H "Authorization: Bearer $(gcloud auth application-default print-access-token)" \
    -d '{
          "description": "Python environment with data-analysis packages."
        }'
```

The location segment in this URL is `global`, and the version and beta headers are the same ones used in a direct Claude API call.